**I'm uneasy handing SPIRE Server's `api.sock` to a public-facing discovery service. Is there another way to feed it keys?**

There is. That socket is privileged, and the SPIRE OIDC Discovery Provider, which publishes the signing keys Anthropic reads for Workload Identity Federation with the Claude API, can work without it. Replace the `server_api` block in the provider's configuration with a `workload_api` block, and set `socket_path` and `trust_domain` inside it. The provider then obtains the bundle through a SPIRE Agent's Workload API. Choose `workload_api` in either of two cases: the provider should not have access to the Server API, or it runs on a node that cannot reach SPIRE Server.